commit-commands is an official Claude Code plugin for Git workflows. Its listed key features are two slash commands:

```
/commit
/commit-push-pr
```

The claude-automation-recommender skill, which scans a codebase to suggest Claude Code automations, places the plugin in its Git & Workflow category and recommends it when the codebase shows Git commits.